A plugin with no organization-wide installation setting of its own still has an organization-wide value when it sits in an organization marketplace. The value comes from the marketplace, and it is `not_available` for as long as nobody has set a default there. Personal marketplaces, which belong to members, report `null` instead. To see which value such plugins receive, read the marketplace through the Claude Enterprise Plugins API and check `default_installation_preference`.